Support for `budget_tokens`, the manual thinking budget in `thinking: {type: "enabled", budget_tokens: N}`, falls into three groups in the Claude API. Claude 4.7 and later models reject the field with a 400 error. Claude Opus 4.6, Claude Sonnet 4.6 and Claude Mythos Preview accept it, although extended thinking is deprecated on the Claude 4.6 models. Claude 4.5 and earlier models rely on it, because extended thinking is the only kind of thinking they support.